**`domain_already_exists` leaves the updated entry as it was**

When `domain_already_exists` (status `409`) is the Claude Tag API's reply to an update, the domain entry that you tried to change keeps allowing or blocking what it did before. A different entry in the Bundle already has the `match` and `action` that you sent. If that entry replaces yours, delete the one that you attempted to update. The Claude Tag API is in beta, with access limited to Claude Enterprise organizations.